**All our log sources get normalized to one shared schema. Can Security posture data from claude.ai join them, or is it a one-off format?**

If that shared schema is the Open Cybersecurity Schema Framework (OCSF), it can join. Security posture events, which are the Activity Feed activities that record changes on the Security posture page in claude.ai Organization settings, are read through the Compliance API and can be mapped to OCSF for normalization.

The same events can drive alerts on risky changes. For example, the feed records an activity when someone attests to a control, changes an attestation, or clears one, where an attestation is a person's recorded statement of how the organization stands on a recommended control. The Compliance API must be enabled before you can read any of these events.